Every few weeks, the agent that marks up parts in an orchestra's notation software gains a new mouse ability. The music librarian wants each new ability to need her approval from day one, without depending on someone remembering to update a list.

In the computer toolset of the Claude Python and TypeScript SDKs (beta), a `confirm` callable decides whether each call runs. One built on an ask-first list approves whatever isn't listed, and that includes tools added later. Inverting the list makes it fail closed: approve only the four tools with no effect on the desktop and ask about all others.

```python
from anthropic.tools.computer import BetaComputerConfirmContext

NO_EFFECT = {"screenshot", "zoom", "cursor_position", "wait"}


def confirm(context: BetaComputerConfirmContext) -> bool:
    if context.member in NO_EFFECT:
        return True
    return ask_user(f'Allow the "{context.member}" tool?')
```

`context.member` is the tool's name, and `ask_user()` is the developer's own function for prompting a person. A newly implemented tool now lands on the asking side.